**Handling overlapping, broken or unattended approvals**

Suppose three tool calls request approval together in a Claude Managed Agents session with async tools, the mode in which the agent carries on while calls are open. The reviewer should get those requests one after another. If the approval code crashes, or nobody is attending the client, the answer sent for the call should be `"deny"`. That default is called failing closed. In Python, the ordering comes from holding one shared `threading.Lock` while your own approval function runs, and the crash case is covered by an `except Exception` branch that sets the result to `"deny"`.